**Worked example: Claude Tag usage by category and Slack member**

An administrator wants to know how Claude Tag, the Claude product in Slack, spent tokens in one week. She calls the Claude API's beta usage endpoint with an Admin API key (a key with the `read:analytics` scope also works; organizations with HIPAA readiness enabled get a 400 error):

```
GET /v1/organizations/analytics/usage?starting_at=2026-03-02T00:00:00Z&ending_at=2026-03-09T00:00:00Z&group_by[]=claude_tag_category&group_by[]=claude_tag_user_id
```

With no `time_bucket_width`, the `data` array has one `BetaAnalyticsUsageItem` row for each category and member pair that has usage, ordered by `order_by` and `order`. Only the two requested dimensions are populated in each row's `group` object. Three abbreviated examples:

```json
{"claude_tag_category": "engaged", "claude_tag_user_id": "U0123ABCDEF"}
{"claude_tag_category": "monitoring", "claude_tag_user_id": null}
{"claude_tag_category": null, "claude_tag_user_id": null}
```

The first is `engaged` usage, where a person addressed Claude in a channel or thread. `U0123ABCDEF` is a Slack user ID, not a claude.ai user ID.

The second is `monitoring`, Claude watching a channel it was asked to monitor. Such usage isn't attributed to a single user, and neither is `proactive` usage that Claude initiated, so per-member rows can add up to less than the Claude Tag total.

The third holds usage that isn't Claude Tag, for which both fields are null.

She may also see `proactive` (Claude responded without being addressed), `scheduled` (a scheduled routine ran) and `dm` (direct messages with Claude), and new categories may be added over time. A team breakdown needs a separate request, because `claude_tag_user_id` can't be combined with `group_by[]=rbac_group_id` or the `rbac_group_ids[]` filter.